**Q: For the vocabulary list on a `k12-lesson-differentiation` math worksheet, I figured Claude should write a little Markdown table with pipes into a `text` field. Right?**

That approach is ruled out. In the math worksheets of Anthropic's `k12-lesson-differentiation` skill (anthropics/k12-teacher-skills on GitHub), the Vocabulary section is filled by a block that pulls from the data shared by all tiers:

```
from_shared: vocabulary
```

The renderer formats the term–meaning pairs itself, so no hand-built table is needed. The skill's instruction to Claude is to "never type a pipe-character table into a `text` field." Pulling the glossary from `shared` also keeps it identical on the worksheets for all three tiers (below, at and above grade level), which the skill requires.